**Does Claude Academy's teacher course ever show the whole framework used on one real job, start to finish?**

Yes. The lesson you want is "Tying it all together" in the Claude Academy course AI Fluency for K-12 Educators. It runs 8 minutes, and its video follows a complete end-to-end 4D workflow on a real teaching task. The 4D workflow means applying the course's four competencies, Delegation, Description, Discernment, and Diligence, to one piece of work with AI. Earlier in the course you practice each competency separately, and this lesson is where you watch them combined. It comes just before the closing lesson, which has a final build exercise and resources for continuing your practice.